Admin rights are the evidence that Anthropic uses to tell which organization a cloud account belongs to. A short setup has to be run inside the cloud, and only an administrator of the account is able to run it. Before that, the organization supplies the ID of its AWS account, Google Cloud project, or Azure subscription, and afterward the result is checked. Both the ID entry and the check happen in the Verification Portal, the place for requesting Anthropic's programs, and the outcome is a linked cloud account for Claude.